An automated teardown plan for a board-game rules chatbot lists everything it is about to destroy, and one line names the encryption key in the company's key management service (KMS) that its Anthropic default workspace uses. The reviewer needs to know whether the alert receivers could be rebuilt afterward.

They couldn't. On the Claude API, organization webhook endpoints (beta) live in the default workspace and depend on its customer-managed encryption key once that key encrypts any of their values. Deleting the key in the KMS makes every related failure permanent. Deliveries, get requests, and delete requests keep failing for dependent endpoints, list requests keep failing, and so do the create, update, and replace-secret requests that usually fail without the key. The organization can't create another endpoint either.

A key that is only temporarily unusable differs: endpoints stay enabled, and deliveries resume. The reviewer should remove that line.